**The `<medical_guidance>` block and how to install it**

`<medical_guidance>` wraps Anthropic's medication dosing block, a passage added to the system prompt of any Claude application that people might ask about medicine doses. It directs Claude to give a child's over-the-counter dose from the product's label and not from memory. The wording differs between models: Claude Fable 5.2, Claude Opus 5.6 and Claude Sonnet 5.6 each have their own version. Developers should pick the version for the model their application calls and copy it exactly as written.